**Q: I'm building a chat app where users ask Claude things like "What open pull requests are there across all my repositories?" If I skip MCP, what do I have to build?**

Without the Model Context Protocol (MCP), you create a tool for every GitHub operation you want to support. A tool here is a function Claude can call, and each one needs two pieces from you: a schema that defines it and a function that does the work. So `get_repos` needs a schema and a function, `search_issues` needs a separate schema and function, and every further operation adds another pair. All of these tools live on your own server. MCP is the alternative, since a GitHub MCP Server already has such tools implemented.